**`models[]`, `slack_channel_ids[]` and `user_ids[]` in the Claude Enterprise cost report**

`models[]`, `slack_channel_ids[]` and `user_ids[]` are filters of `GET /v1/organizations/analytics/cost_report`, the legacy Claude API cost report for Claude Enterprise plans (scope `read:analytics`). `models[]` lists the models to include and defaults to all models. `slack_channel_ids[]` keeps usage that originated from specific Slack channels. `user_ids[]` keeps specific users, identified by tagged user ID. Each array parameter of this endpoint, `group_by[]` included, accepts at most 100 items.

```
GET /v1/organizations/analytics/cost_report?starting_at=2026-03-01T00:00:00Z&user_ids[]=<tagged user ID>
```